**I figured a Bedrock course would stick to API calls and that I'd need to look elsewhere for Claude Code. Does Claude with Amazon Bedrock touch agents at all?**

It does. This Claude Academy course has an "Agents" section that includes Claude Code. The lessons start with Claude Code in action, then cover enhancements with MCP (Model Context Protocol) servers, parallelizing Claude Code and automated debugging.

Computer Use gets two lessons, one named for the feature and another on how Computer Use works. The section closes with a lesson on the qualities of agents. "Agents" is the last teaching section of the course: it follows "Model Context Protocol" and leads into the final assessment quiz.